**Questions and answers: forms and the view-pdf skill in PDF Viewer for Claude**

*Can the PDF Viewer plugin for Claude be used to complete a PDF form?*
Yes. Filling forms with visual feedback is among the uses that the plugin's listing names, and the user can download the annotated copy of the PDF afterward.

*Which command handles forms?*
The slash command /fill-form does. It fills the form fields of a PDF interactively, and the visual feedback it gives is live.

*What is view-pdf?*
It is the skill included in the PDF Viewer plugin, and it is described as an interactive PDF viewer.

*When is view-pdf meant to be used?*
According to its description, it applies "when the user wants to open, show, or view a PDF and collaborate on it visually". The description then lists forms of that collaboration: annotate, highlight, stamp, fill form fields, place a signature or initials, or review markup. Form filling therefore appears both in the view-pdf description and as its own command, /fill-form.

*What else comes with the plugin?*
Apart from view-pdf and /fill-form, PDF Viewer includes three more slash commands, which are /annotate, /open and /sign. It also includes a component named "PDF" that runs on the user's computer.